Finding a next investment, identifying promising hires and building a targeted prospect list are different jobs, yet one plugin in the Claude marketplace is presented as serving all three. Its listing places these uses right after describing research on companies, founders and investors inside Claude. The plugin is Specter, filed under "Company discovery & research."